A marina operator let Claude use its berth-booking tools across the whole Slack workspace in spring, then added the same tools to the fuel dock channel as well. Now the fuel dock should lose them, and the developer has planned one removal call.

That plan falls short. In Claude Tag, the tools come from a Bundle, a named set of access with optional instructions, and each attachment to a channel or workspace is a Bundle target. Detaching removes one target only. Claude keeps the access through any other attachment, here the one on the workspace, which reaches the workspace's channels. The developer should look up where the Bundle is attached and detach each target that still covers the channel, which can take several requests. Running sessions might also keep the Bundle's plugins and instructions. The Claude Tag API is in beta and available to Claude Enterprise organizations only.